A model's knowledge stops at its cutoff date, but a travel app may have to tell users about a rail strike announced today and show where the report came from. Claude Platform covers both needs with one stable feature. It reaches live web content, returns the search results inside the API response, and attaches citations for sources taken from those results. The feature is the web search tool, named `web_search` in Messages API requests, and `claude-sonnet-5-6` is one of the models that support it.